A nightly job at a regional newspaper logs only an ID whenever it touches a target record in the organization's Claude setup. Kwame, the on-call engineer, has one of those IDs and wants to see the single record behind it.

In the Anthropic TypeScript SDK, the beta `retrieve` method on `bundles.targets` fetches one target of a Claude Tag bundle. A bundle is an organization-level Claude Tag resource that has targets nested under it. The method takes the target's ID first:

```ts
const target = await client.beta.organization.claudeTag.bundles.targets.retrieve(
  targetID,
  { ...params },
);
```

`client` is the SDK client, and `params` stands for the request parameters. Behind the call is GET /v1/organizations/claude_tag/bundles/{bundle_id}/targets/{target_id}, which yields a `BetaClaudeTagBundleTarget`. Although the path includes {bundle_id}, Kwame puts `targetID` in the first position.